A developer who runs the Claude Code CLI through Amazon Bedrock, Google Cloud's Agent Platform, Microsoft Foundry or another third-party provider can't have Claude click, type or view the screen on a Mac. That capability needs claude.ai authentication. Its name is computer use, and it's delivered by the built-in `computer-use` MCP server, which stays out of the `/mcp` list unless the user is authenticated through claude.ai.